Mateo leads a team with two automation goals. He wants his own script to react each time Claude Code creates a task, and he wants a web service the team already runs to create worktrees and tell Claude Code where they are.

Claude Code 2.1.84 addressed both through hooks. It added the `TaskCreated` hook, which fires when a task is created via `TaskCreate`, so Mateo attaches his script to that event.

The same release added `type: "http"` support to the `WorktreeCreate` hook. With that type, the created worktree path is returned in the response JSON via `hookSpecificOutput.worktreePath`. Mateo's service therefore creates the worktree and puts its path in that field of the JSON it sends back.